At a twelve-person startup, Oleg copies diffs into a chat window by hand whenever a colleague asks for a second look. He would like the feedback to appear on the GitHub pull request itself, without anyone copying anything.

Code Review does this. Claude reviews the pull request and posts findings as inline comments ranked by severity. A review is started by pull request activity, depending on the repository's setting, or by an `@claude review` comment from someone with write access. It runs on Anthropic infrastructure.

The feature is available to organizations on a Team or Enterprise plan with GitHub repositories, once an Owner or Claude Ship admin turns it on. Oleg's company is on the Team plan, so he asks its Owner to install the Claude GitHub App and select the repositories. Code Review may miss issues, and by itself a review doesn't approve or block the pull request.